Monthly API credits, the Claude Platform credits included with Claude Max, Ultra, and Team plans, carry two conditions on the subscription itself. First, the subscription must be active and in good standing. Second, a new subscriber has to wait: the credits can be claimed only after seven days on an eligible plan.